**Q: Issue keys in Canopy look like CAN-123. If an issue moves to another project, that prefix should change with it, yes?**

Yes. The Canopy build plan in Anthropic's archived `anthropics/riv2025-long-horizon-coding-agent-demo` repository says moving an issue changes its project and updates the key prefix. Cloning instead makes a duplicate with a new key.

Issue management in this JIRA-like app also covers creating, editing, watching and sharing issues, plus parent-child linking (epic-story and story-subtask). Deleting asks for confirmation and offers an option to archive instead. With several issues multi-selected, bulk operations can change assignee, change priority, add or remove labels, move them to a sprint, or delete them.